A farm-equipment dealer's parts finder, written in Java, has a small hook that stamps each outgoing Claude request with the API version from a config file. It worked for months. After the library upgrade, requests go out with a second version value.

The hook is an interceptor, code that modifies a request before it is sent. In v2 of the Claude API Java SDK, the backend added the default `anthropic-version` header after interceptors ran. In the release for API version `2026-10-21`, the client adds the default first, so `putHeader("anthropic-version", version)` adds another value on top of it.

Call `replaceHeaders` in place of `putHeader`:

```java
// v2 style: now adds a second value
request.toBuilder()
    .putHeader("anthropic-version", version)
    .build();

// Fixed
request.toBuilder()
    .replaceHeaders("anthropic-version", version)
    .build();
```

Any interceptor that sets its own version needs the same edit.